Impatient fans often send a second text to a concert-ticket chatbot before the first reply arrives. The bot, running Claude Opus 5 on the Messages API, has already added a one-turn note after the first text, so the second text lands right behind it and the request gets a 400 error.

The note is a turn-scoped system message (`clear_at: "next_user_message"`, beta header `mid-conversation-system-clear-at-2026-08-21`). Whether it is still rendering or already cleared, it obeys the placement rules for any system message with content, so a `user` message can't come directly after it. An `assistant` turn has to separate them: append Claude's reply first, then the fan's second text. Tool loops face the same rule, since messages holding only `tool_result` blocks are user messages too. When the bot checks several venues in one round, it returns all results in a single user message and adds its reminders after that message.